**Three habits that trip up `ant` CLI users on EFS storage tasks**

People who already use the `ant` CLI bring habits that don't suit Admin API requests for customer-owned storage, the Enterprise Frontier Safeguards (EFS) beta feature that keeps a workspace's Sealed Safety Data in your own bucket. The cases below come from setting up a Google Cloud Storage bucket.

*Habit one: keeping an API key exported all day.* These requests call for an access token with the `org:admin` scope. Adding `ANTHROPIC_AUTH_TOKEN` next to an existing `ANTHROPIC_API_KEY` doesn't switch credentials, because the key wins when both are set, in the CLI and in the Anthropic SDKs alike. Prepare the shell in two steps:

```bash
export ANTHROPIC_AUTH_TOKEN="<org:admin access token>"
unset ANTHROPIC_API_KEY
```

*Habit two: assuming the CLI covers every header.* It sends the credential and `anthropic-version` for you, and it adds the EFS beta header to requests about an External Storage (Anthropic's record of your bucket). Attach and detach are different. They are workspace requests that set `inference_data_privacy`, and the CLI gives them no beta header. Put `--beta efs-2026-10-01` on those commands.

*Habit three: discarding the output of a failed command.* When the Admin API refuses a request, the CLI prints the entire response body. Read it, and look for `error.details.error_code`. A script that throws this output away loses the field you need to check.